**`/config` toggle behavior and the startup issues line (Claude Code 2.1.183)**

`/config`, the Claude Code command for viewing and changing settings, handles keys differently as of version 2.1.183. Enter and Space both change the selected setting. Esc saves and closes, where it previously reverted. The same release removed the "setup issues" line that appeared under the logo at startup. Configuration issues are now seen by running `/doctor` or by using `--debug`.